**Design note: credentials and approvals for a pull request agent**

*Context.* We are building a Claude Managed Agents agent that fixes small bugs for individual users. It also calls a third-party issue tracker and an MCP server protected by OAuth.

*Repository access.* We will use GitHub access. It mounts repositories in the session's sandbox and offers the GitHub MCP server for pull requests, which covers both halves of the job.

*Credentials that belong to users.* Each user has a separate login for the issue tracker, so these go into vaults. A vault is a store of per-user credentials for third-party services. We register the credentials once and then reference them by ID at session creation.

*The agent's own identity.* The OAuth-protected MCP server should see the agent itself as the caller. Workload authorization grants, part of the vaults family of features, fit this case. They are signed, short-lived grants that let an agent call such a server as itself, and they leave us with no secret to store.

*What may run without asking.* Permission policies decide how each tool call is treated. A call can be allowed, can wait for our approval, or can be checked by the server. The policies apply to built-in tools, MCP tools and custom tools, so the same mechanism governs the agent's bash commands, its MCP calls and tools we define ourselves.

*Packaging.* The model, system prompt, tools, MCP servers and skills will live in an agent configuration, which is versioned and reusable. We will create and test it in the Console agent builder, the visual interface for agents in the Claude Console.